**Claude Tag session visibility: public and private channels**

Claude Tag sessions on claude.ai are visible according to the kind of Slack channel they came from, and always only to accounts in the Claude organization paired with the workspace. For a public channel, any workspace member can open the session. For a private channel, the session opens for members of that channel and for the person who started it. Someone outside that group sees a not-found page and needs to ask to be added to the private channel.